**Console full of event objects instead of words**

*`client.messages.stream` works, but logging each `event` dumps objects. I just want Claude's prose. TypeScript SDK.*

Filter on two fields, then write one. With the Claude API TypeScript SDK, the reply text is in events whose `type` is `"content_block_delta"` and whose `delta.type` is `"text_delta"`. The fragment itself is `event.delta.text`:

```typescript
const stream = client.messages.stream({
  model: "claude-opus-5-6",
  max_tokens: 64000,
  messages: [{ role: "user", content: "Write a limerick about tea" }],
});

for await (const event of stream) {
  if (
    event.type === "content_block_delta" &&
    event.delta.type === "text_delta"
  ) {
    process.stdout.write(event.delta.text);
  }
}
```

Both checks matter, since a `content_block_delta` can also carry other kinds of delta, such as `thinking_delta`. Writing with `process.stdout.write` joins the fragments into continuous text.